The render order for prompt caching in the Claude API is `tools` -> `system` -> `messages`. It determines what lies ahead of a breakpoint, meaning a block marked with `cache_control`. Tools come before the system prompt, so a breakpoint on the last system block caches the tools and the system prompt together:

```json
"system": [
  {"type": "text", "text": "<large shared prompt>", "cache_control": {"type": "ephemeral"}}
]
```